**Is "structured outputs" on the Claude API just one JSON setting?**

No, the name covers two features, and each controls a different thing.

JSON outputs are configured through `output_config.format`. They set the format of Claude's response, so the answer arrives as JSON that follows the schema you supplied.

Strict tool use is enabled by setting `strict: true` on tools. It guarantees schema validation on tool names and tool inputs.

To choose, look at what your code consumes. If it parses the answer Claude writes, configure JSON outputs. If it receives the inputs Claude passes to your tools, turn on strict tool use. The two can also appear in the same request.